A logistics company shows a live agent session on dispatchers' dashboards, and every browser tab opens its own feed of the session's events. During a busy shift, new tabs start failing with a `429` error from the self-hosted Claude Managed Agents server.

Each feed is an event stream, and `limits.max_streams_per_session` (environment variable `CMA_LIMITS__MAX_STREAMS_PER_SESSION`) limits them. It is the most event streams that clients can have open on each server for one session and its threads. The default is `64`, and an attempt to open another at the limit returns a `429`.

Streams on the session's threads are included in the count, so a dashboard that also follows threads uses up the allowance sooner. The count is kept for each server. To fix the errors, the team can open fewer streams, raise the value in the YAML settings file, or set `0` to remove the limit.